**Q: I'm setting up the Claude Customer Support Agent in a hurry. Can I close the AWS access key screen now and come back to copy the values tomorrow?**

Don't close it yet. The Claude Customer Support Agent README in anthropics/claude-quickstarts warns that the AWS Access Key ID and Secret Access Key are visible only once, during creation. Save both securely while they are on screen, then paste them into your `.env.local` file:

```
BAWS_ACCESS_KEY_ID=your_aws_access_key
BAWS_SECRET_ACCESS_KEY=your_aws_secret_key
```

A second warning in the README says to keep your keys secure and never share them publicly.